**We have several AWS accounts. How can I be sure my Claude requests are charged to the right one?**

Ask the AWS CLI who you're signed in as:

```bash
aws sts get-caller-identity
```

Two fields in the output matter. `Account` should be the ID of the AWS account your admin told you to use. `Arn` is AWS's full name for the role you're signed in as, and it should include the name of the role you picked.

This check is worth doing because usage of Claude in Amazon Bedrock goes on your AWS bill. Run it after signing in, and again in the same terminal after your first request. If the account or the role is wrong, run `aws configure sso` again and choose the right ones.